**I retook the photo, swapped IDs, and now I have no attempts left on Claude's identity check. Is there anyone I can reach?**

Yes. When you've used your attempts and still can't complete identity verification on Claude, contact Anthropic through the help form, and Anthropic will take a look. The form is linked in the Claude Help Center article titled "Identity verification on Claude".

A failed check isn't the only reason to use it. The help form is also the way to ask questions about identity verification, your data, or the verification process. A banned account is handled separately, through the appeal form.